Claude may still reach a GitHub repository from Slack after one Claude Tag Bundle stops listing it, for example because another Bundle grants it. Look for that leftover access first. Then take the repository away by resending its list minus that entry, or clear all entries by sending the list empty. Both use the Bundle repositories update in the beta Claude Tag API for Claude Enterprise organizations. In Python, emptying the write access list looks like this:

```python
result = client.beta.organization.claude_tag.bundles.repositories.update(
    "capp_011CZkZjLP1cWxj5EtMmdgbq",
    repositories=[],
)
```